**Doesn't the /first-week-plan skill just produce a generic onboarding schedule from whatever Claude knows about HR?**

No. The example skill in Claude Academy's HR tutorial is told to work from the team's own material. A skill is a saved set of instructions for one task, and the instructions in `/first-week-plan` name three sources: the team's onboarding template, the hiring manager's notes, and the leave addendum that matches the new hire's location. A London hire, for example, gets a plan that uses the leave addendum for London. In the tutorial these files sit in a People team project in Claude, so replace the manager's notes there before running the skill for someone new.